**I assumed Claude Platform on AWS has one endpoint for signed requests and another for API keys. Which URL goes with which?**

There is no such split. Claude Platform on AWS supports two authentication methods, and both use the same base URL and the same request format. The primary method is AWS IAM with Signature Version 4 (SigV4) request signing. The second is API key authentication, with keys generated in the AWS Console.

If a local script uses a key while a deployed service signs with SigV4, both point at the same base URL and build their requests in the same format. What differs is how each request authenticates.